**I usually have a pile of tabs open in Brave. My understanding is that the Brave (AppleScript) extension gives Claude separate tools for handling tabs and for moving between pages. Have I got that right?**

That's correct. The Brave (AppleScript) extension in the Claude marketplace has five tab-related tools for Brave Browser: `get_current_tab`, `list_tabs`, `close_tab`, `switch_to_tab` and `reload_tab`. As their names indicate, they cover getting the current tab, listing tabs, closing one, switching to one and reloading one.

For navigation, the extension includes `open_url`, `go_back` and `go_forward`. These handle opening a web address and moving backward or forward in the browser. Together the two groups account for eight of the extension's ten tools.